**Can I skip creating an agent and just open a Claude Managed Agents session directly? I only need a quick one-off run.**

You can't skip it, even for a single run. Creating the agent is a prerequisite, and every Managed Agents flow begins with this call:

```
POST /v1/agents
```

The reason lies in how sessions are defined. A session, which is a stateful interaction created under `/v1/sessions`, refers to an agent that already exists, using that agent's ID. Without an agent there is no ID to reference. So the order is fixed: first create the agent object, which carries `model`, `system` and `tools`, and then start a session that references its ID together with an environment and your initial instructions.